**How do I confirm the new MCP tunnel project actually works before shutting down the old one?**

*Both Docker Compose projects for our Claude Enterprise tunnel are up. One tool call from Claude succeeded. Good enough?*

Not necessarily, because either project can take a call while both are connected. Look for evidence in the new project's proxy log, where `NEW` is the shell variable holding the second project's name:

```bash
docker compose -p "${NEW:?}" logs mcp-proxy
```

Keep making tool calls from Claude until this log shows `request completed` with a status of `200` or `202`. There is a second condition as well: no call may fail during the test. Proceed to stopping the first project only when the log line has appeared and every call has succeeded.